**Q: Does computer use even work on Claude Models on Google Cloud (Anthropic managed)? I can't tell which tool version goes with which model.**

Computer use is supported there, but the tool version picture is only partly settled. What's known is that four models reject `computer_20251124` on this platform: Claude Fable 5.2, Claude Mythos 5.2, Claude Opus 5.6 and Claude Sonnet 5.6. For Claude Fable 5.2 and Claude Mythos 5.2 that rejection applies everywhere except Amazon Bedrock. The version to use instead is `computer_toolset_20260801`.

Beyond those cases, which tool versions the platform accepts is unconfirmed. If you pair another model with a computer use tool version, run a test request first and don't treat the pairing as supported until it succeeds.